**Putting together a cost plan for Claude Mythos 5.2 on Bedrock. Can I include fallback credit as a line item?**

Leave it out. Anthropic's docs don't list Claude Mythos 5.2 on Amazon Bedrock for fallback credit, and Claude Fable 5.2 on Bedrock is missing from that listing as well, so neither model should be assumed to have it there. Both models reach Bedrock through the `bedrock-runtime` endpoint only, which means general statements about what Bedrock supports don't automatically extend to them. A plan for either model on Amazon Bedrock should hold up with no fallback credit at all.